**`/policy-redraft` with no policy owner configured**

The `/policy-redraft` skill in the regulatory-legal plugin of Anthropic's claude-for-legal repository does not stop when a policy has no owner in the `## Policy library` part of the plugin's config. It tells Claude to still produce the redraft and to put this in the memo's reviewer note: "No policy owner is set for [policy] in `## Policy library`. Assign one with `/regulatory-legal:cold-start-interview --redo` so the approval path is routable."